**A new project rule that Claude hasn't picked up**

Halfway through a Claude Code session, Luis, a mobile developer, adds a line about naming conventions to the CLAUDE.md instruction file at his project root. The next reply arrives as fast as ever, but it doesn't reflect the new rule.

Both observations have one cause. Claude Code reads the project-root and user-level CLAUDE.md files at session start and holds them in memory. A mid-session edit leaves that held version alone, so the prompt cache, which reuses the unchanged start of each request, stays intact, and the new text isn't loaded yet. Luis has three ways to reload the files:

- run `/clear`
- run `/compact`, which replaces the message history with a summary
- restart Claude Code

Nested CLAUDE.md files in subdirectories follow different timing, because they load later, on demand.